An application built on the TypeScript Agent SDK sometimes has to return to an earlier conversation, return to one exact point in it, or pick a session's identifier itself. Each need has its own option. To pick up an earlier session, pass its session ID as `resume`. To resume at one particular message, pass that message's UUID as `resumeSessionAt`. When the session should carry a specific UUID instead of an auto-generated one, set `sessionId`. Every one of these values is a string.

```typescript
// Go back to a specific message
const rewindOptions = { resume: sessionId, resumeSessionAt: messageUuid };

// Use a chosen UUID for a session
const namedOptions = { sessionId: myUuid };
```